When several people sync one React design system from Claude Code, two things keep them publishing to a single Design System artifact on claude.ai. The first is access: on Team and Enterprise plans, give each teammate editor rights on the artifact. The second is a shared record of the artifact's link in the repository. Claude writes that link during `/design-sync` into `.design-sync/artifact.json`, which should be committed.